A publishing company has a Slack workspace for its events team, and the Owner wants the company's spending on Claude there paused, in channels and in private chats from staff without a Claude account. Editors with connected accounts should keep their own DMs.

In Claude Tag, the workspace's switch does this. From the **Channels** tab under **Claude's access**, she opens the workspace's page and turns off **Enable Claude Tag in this workspace** at the top of its **General** tab. If the workspace follows the **Slack** page, the switch is **Respond in all channels** (or **Respond in channels**) at the top of that page's **General** tab.

Organization-billed DMs from members without a Claude account stop, including for those who have already started. Claude also stops responding in every channel that follows that switch. One-to-one DMs from members who have connected a Claude account keep working.